When a patent triage cannot obtain maintenance fee status, the required wording is "maintenance fee status not verified from search result — confirm in PAIR before relying on in-force status." Gaps elsewhere stay gaps as well: no made-up patent numbers, no imagined expiration dates, no claim elements filled in without support from the file. Each patent is traced either to the search that surfaced it or to the user who raised it. Anthropic's ip-legal plugin gives Claude these instructions in its freedom-to-operate skill, `fto-triage`, under the rule "Do not supplement silently."